To decide whether a retrieval augmented generation (RAG) pipeline answered a question correctly, a second model can read the pipeline's output next to a reference answer and return a structured verdict. An answer that failed looked like this when Claude 3.5 Sonnet graded responses written by Claude 3 Haiku:

```xml
<content>
<explanation>...</explanation>
<is_correct>false</is_correct>
</content>
```

The `explanation` element holds the reasoning, and `is_correct` holds `false` for a failure or `true` for a pass. This comparison of a Generated Answer with a Correct Answer is the end-to-end evaluation in the Claude Cookbook RAG guide of July 2, 2024.